**Can I copy a sample locked-down managed settings file for Claude Code and ship it to the whole company as is?**

Treat a sample as a starting point and customize it to your environment. Each deny rule removes some capability, and the right balance depends on the data classification of the repo. Consider this excerpt:

```json
{
  "permissions": {
    "deny": [
      "Read(.env*)", "Read(./secrets/**)",
      "WebFetch", "Bash(curl *)", "Bash(wget *)"
    ]
  }
}
```

These rules stop Claude's file tools, and by default sandboxed commands, from reading the project's `.env` files and `./secrets` folder. They also take away the WebFetch tool and the usual `curl` and `wget` commands. Weigh each rule that way before keeping it. The Claude Code settings reference documents all keys, including the managed-only ones.